**Q: We've got both Databricks and Snowflake. For answering ad-hoc questions in Claude Cowork, do I have to connect both, and what does each one do?**

You don't need both, because Snowflake is optional. The Databricks connector lets Claude Cowork read your semantic layer and run SQL against the lakehouse, so an answer to a data question arrives along with the query behind it. The Snowflake connector is useful when the answer isn't in the semantic model yet, since it lets Cowork query the warehouse directly. Both are set up in Cowork under Customize → Connectors.